A catalog page built from a Claude Enterprise organization's plugins might show a title, a summary, a version and dates for each row. The Plugins API list response supplies all of them. The title `Sales Toolkit` comes from `display_name`, distinct from the `name` value `sales-toolkit`. The summary is `description`, a version such as `"1.4.0"` is `manifest_version`, and timestamps such as `2026-09-01T17:04:11Z` fill `created_at` and `updated_at`. Each row can be keyed on the `plugin_`-prefixed `id`. These objects, typed `"plugin"`, are found in `data`, which is returned together with a `next_page` token.